**`PATCH /v2/meetings/{meetingId}`**

`PATCH https://api.zoom.us/v2/meetings/{meetingId}` updates an existing Zoom meeting. It can change `topic`, `start_time`, `duration` and a `settings` object containing `host_video`, `participant_video`, `join_before_host`, `waiting_room`, `mute_upon_entry` and `auto_recording`, the last taking `'local'`, `'cloud'` or `'none'`. The Meeting Automation guide of the partner-built Zoom plugin for Claude wraps it this way, with fallback values chosen by the example:

```javascript
async function updateMeeting(meetingId, updates) {
  await axios.patch(
    `https://api.zoom.us/v2/meetings/${meetingId}`,
    {
      topic: updates.topic,
      start_time: updates.startTime,
      duration: updates.duration,
      settings: {
        host_video: updates.hostVideo ?? true,
        participant_video: updates.participantVideo ?? false,
        join_before_host: updates.joinBeforeHost ?? false,
        waiting_room: updates.waitingRoom ?? true,
        mute_upon_entry: updates.muteOnEntry ?? true,
        auto_recording: updates.autoRecording ?? 'none'
      }
    },
    { headers: { 'Authorization': `Bearer ${accessToken}` }}
  );
}
```